**How a Ruby client learns that its approval is needed**

Some tool calls in a Claude Managed Agents (beta) session wait for the client's decision. This happens when the permission policy is set to ask every time (`always_ask`), and it also happens under `auto` if that policy reached no determination on the call. MCP tool calls are not exempt, so a client that watches only `agent.tool_use` overlooks pauses on `agent.mcp_tool_use`. The signal on both kinds of event is the field `evaluated_permission`, which the Ruby SDK code compares with a Symbol:

```ruby
paused = event.evaluated_permission == :ask
```